The `anthropic_beta_plugin_marketplaces` data source, part of the public beta Anthropic Terraform provider, accepts five arguments, and none of them is required. They are `betas` (a list of strings), `max_items` (a number), and three strings: `organization_id`, `owner_type` and `source`. Although the schema marks `organization_id` as optional, a key with no organization of its own must always pass it. The plugin marketplaces the data source finds come back in the read-only `items` list.